`capabilities.context_management` appears in the example response of the Claude Models API's Get a Model endpoint (`GET /v1/models/{model_id}`). It carries one overall `supported` flag and three nested entries, `clear_thinking_20251015`, `clear_tool_uses_20250919` and `compact_20260112`, each with a `supported` flag of its own.

```json
"context_management": {
  "clear_thinking_20251015": {
    "supported": true
  },
  "clear_tool_uses_20250919": {
    "supported": true
  },
  "compact_20260112": {
    "supported": true
  },
  "supported": true
}
```